A developer who wants Claude to change files directly, execute commands and make commits needs an agentic tool, one that carries out these actions itself. The Anthropic product for that is Claude Code. Someone with desktop files to manipulate and no programming task can use it too, since this coding tool, although built with developers in mind, handles file manipulation of all kinds.